An administrator of a third-party (3P) Claude Desktop deployment may need to stop plugins from connecting to certain remote servers, even ones that `allowedPluginMcpServers` lets through. Listing URL patterns for those servers in `deniedPluginMcpServers` does this, because a denial wins over the allow setting. The block covers Chat, Cowork and Code sessions, and in Code it extends to matching servers defined in Claude Code's configuration files. Nothing is denied while the key is empty or absent. The setting first shipped on 2026-09-29 in v2.16120.0.